Audit logging setup and policy writing for Claude Platform on AWS are documented in two separate AWS manuals. An engineer configuring audit logs should turn to the AWS CloudTrail User Guide. Someone who needs to know how a policy document is written, or how its statements are evaluated, for example in a policy that uses `aws-external-anthropic` actions, will find that in the AWS IAM User Guide.